**Q: I've always believed the only way to take bypass permissions mode away from Code users is a Claude Code managed-settings file. Is that still so on Claude Desktop on 3P?**

No, there's a Desktop key for it: `disableBypassPermissionsMode`, which requires Claude Desktop 1.46388.1 or later. With it, Claude Desktop on 3P stops offering bypass permissions mode, and a session that requests the mode is started in a stricter permission mode instead. This works independently of Claude Code managed-settings precedence.

The route you know remains valid too. A separately deployed Claude Code managed-settings file that sets `permissions.disableBypassPermissionsMode` to `"disable"` removes the mode as well. Check your installed version before relying on the Desktop key, since earlier releases don't meet its requirement.